# Briefing: Searching and Checking a Trip with the Tineo Plugin

**Subject.** Tineo is a travel-planning service whose plugin connects a user's Tineo account to Claude. This briefing covers what Claude can look up once the two are connected.

**Searching for options.** Claude can search five categories through Tineo: flights, hotels, Airbnb stays, restaurants and things to do.

**Searching what the user already has.** Claude can also find details across the user's trips and travel documents, such as a detail recorded in an earlier itinerary.

**Checking an upcoming trip.** Tineo's listing names four tasks in this area. Claude can check flight status, check trip weather, generate packing lists and review expenses.

**Flight tools.** The plugin exposes named actions called tools, and seven of them concern flights. Two carry "quickadd" in their names, `flight_quickadd` and `flight_quickadd_lookup`. The others are `flight_route_lookup`, `flight_status_for_segment`, `flight_booking_link`, `get_flight_airport_conditions` and `get_flight_change_history`.

**Example request.** A traveler leaving tomorrow could ask Claude for the status of the outbound flight, the weather for the trip and a packing list, then ask it to search for a restaurant for the first evening.

**Limits.** A Tineo account is required. If a search leads to an itinerary change, that change is recorded in Tineo only. It does not book, cancel or change a reservation with a travel provider or charge the user's card.